Once a Primary Owner has activated HIPAA compliance and accepted Anthropic's Business Associate Agreement (BAA), members of a Claude Enterprise organization can converse with Claude, speak to it, search the web and run research within eligible features. These are the core chat features named Chat, Voice, Web search and Research. Making files and running code is also eligible, though network access and external sites are excluded. That partly limited feature is file creation and code execution.